Because article numbers in the EU AI Act moved during consolidation, an article number recalled from model knowledge needs checking before use. The text to check against is the Official Journal version, and the check applies to each pinpoint cite to the Act without exception. This warning appears in aia-generation, the AI impact assessment skill in the ai-governance-legal plugin of Anthropic's claude-for-legal repository, as part of its description of the `[verify-pinpoint]` citation tier.